An integration that calls the Zoom REST API and also receives Zoom webhook events has four failure areas to cover at minimum: what to do when a REST call fails, how to ingest webhooks, how to keep processing idempotent so duplicates are ignored, and how to reconcile state after missed events. These four minimums come from the Zoom plugin in anthropics/knowledge-work-plugins, in the file `partner-built/zoom-plugin/skills/general/references/automatic-skill-chaining-rest-webhooks.md`, titled "Automatic Skill Chaining: REST API + Webhooks".